When a Go program needs only Claude's final answer after all tool calls have been handled, it can let the SDK's beta tool runner finish the loop with a single call to `RunToCompletion`:

```go
finalMessage, err := runner.RunToCompletion(ctx)
if err != nil {
	log.Fatal(err)
}
fmt.Println(finalMessage)
```

The `ctx` value is a Go context such as `context.Background()`. The `runner` comes from `client.Beta.Messages.NewToolRunner`, which receives the tools as `[]anthropic.BetaTool` and an `anthropic.BetaToolRunnerParams` whose `BetaMessageNewParams` field sets `Model`, `MaxTokens` and `Messages`.